**Q: Autocomplete shows both `APIError` and `APIStatusError` in Anthropic's Python SDK. Is one a leftover? I thought each SDK had a single base exception.**

Both are real base classes, and Python isn't alone. Three Anthropic SDKs have two bases: Python and Ruby have `APIError` and `APIStatusError`, and PHP has `APIException` and `APIStatusException`.

The other three list a single base class. It is `APIError` in TypeScript, `AnthropicServiceException` in Java and `AnthropicApiException` in C#. TypeScript shares most class names with Python but has no `APIStatusError`.

When handling Claude API errors in Python, Ruby or PHP, the status class is the one that follows your not-found and rate-limit clauses. In Python, `except anthropic.APIStatusError as e` handles any other non-2xx HTTP response and gives you `e.status_code` and `e.message`.